The projected service account token, a token type native to Kubernetes, is a credential that Claude Platform accepts through Workload Identity Federation (WIF). WIF authenticates workloads to the Claude API with short-lived identity tokens from the developer's own identity provider. With these tokens, a workload in a self-managed Kubernetes cluster can authenticate using an identity that the cluster itself provides. This route suits a cluster that does not run SPIRE, the open-source reference implementation of the SPIFFE workload identity standard. Such a cluster has no SPIRE deployment to issue JWT-SVIDs, the signed tokens that carry a SPIFFE ID.